**Q: For a Zoom bot that plays a video file as its camera, I assumed I'd join first and attach the video once I'm in the meeting. Is that how the Zoom plugin's example does it?**

It does the reverse. The video bot example in the Zoom plugin's Windows Meeting SDK guide creates and registers the custom video source before joining. Once `CreateMeetingService` has run, it builds the source, gets the helper from `GetRawdataVideoSourceHelper()`, and calls `setExternalVideoSource`. The call to `Join` comes only after that. `ZoomSDKVideoSource` is the guide's implementation of `IZoomSDKVideoSource`, the virtual camera interface.

```cpp
CreateMeetingService(&meetingService);

videoSource = new ZoomSDKVideoSource("Big_Buck_Bunny.mp4");
IZoomSDKVideoSourceHelper* helper = GetRawdataVideoSourceHelper();
helper->setExternalVideoSource(videoSource);

// configure joinParam, then:
meetingService->Join(joinParam);
```